A script reads an `email` value from each of Claude's replies and passes it to the following step, until a reply arrives without that field and the step breaks. The developer has already refined the prompt, yet missing fields, inconsistent types or invalid JSON still turn up. For schema violations of this kind, Claude Platform offers a way to make the response follow a specific schema so that code can parse it: structured outputs.